A web developer has just joined a team whose site runs on Fastly's edge cloud platform. She works with a coding agent every day and wants to give it detailed knowledge of that platform before she starts changing anything.

The Claude plugin marketplace lists a plugin for this purpose, the Fastly Agent Toolkit. Fastly itself makes it, and its one-line description reads "Fastly development tools and platform skills". The plugin is a collection of six specialized skills that give a coding agent deep knowledge of the Fastly edge cloud platform. Each skill supplies curated reference documentation that the agent consults when it works on Fastly projects. She installs the individual skills that match her workflow, and they then activate automatically based on context.